**Knowledge base answers, automations, code actions and agent setup**

Answering a question from monday.com's official knowledge base, planning and building an automation or a multi-step workflow, running and saving a reusable code action, and configuring another monday.com agent all go past everyday work management. An agent gains these four abilities through the monday.com AI Connector, whose Claude marketplace listing presents them as additions to the day-to-day work that the connector also supports.